Elena, a developer at a telecom reseller, copied a method call from a Zoom reference sample into her Linux bot. The compiler rejects it because the name doesn't match anything in the SDK she downloaded. She wonders whether to trust the sample or the SDK.

The Zoom plugin's Linux Meeting SDK guide says to trust the headers. It warns that reference samples may have outdated method names, and that method signatures should always be verified against the actual SDK header files, which are authoritative. The guide also notes that specific methods and types may vary by SDK version.

Elena opens the headers that came with her SDK download, which the guide's project layout places in `demo/include/h/`. She finds the method's current name and signature there and changes her code to match.